**It's been 20 minutes since I saved our Claude Enterprise IP allowlist, and the Office add-ins act as if nothing changed. I thought 15 minutes was the maximum?**

The 15-minute figure is the general one: IP allowlist changes can take up to that long to apply. Claude Enterprise organizations have three exceptions where a change can arrive later: connections that were already open, the Office add-ins, and Remote Tools. A lag in the add-ins therefore doesn't by itself mean the save failed.

To verify the list, which is a beta feature, ask users on each of your networks to confirm that Claude still opens for them. If a network turns out to be blocked, an owner or primary owner can add its public address.